A Claude Code plugin's listing in Anthropic's directory can carry an icon and four links, each drawn from a string in the plugin manifest (`.claude-plugin/plugin.json`). For a support link, set `supportUrl`; for documentation, `documentationUrl`. The terms of service link comes from `termsOfServiceUrl` and the privacy policy link from `privacyPolicyUrl`. The icon for the listing is given by the field named `icon`.